Gustavo looks after an older MCP server that predates the 2026-07-28 revision of the Model Context Protocol. He wants to choose once how much log output the server sends and then watch it while he calls tools.

The MCP Inspector's **Logs** tab does this on a legacy connection. In legacy MCP, logging is session-scoped. The client sends `logging/setLevel` once, and the server emits `notifications/message` at or above that level for the rest of the session.

With the server's Protocol Era on `legacy`, which is the default, the Logs tab shows a **Set Active Level** selector and a **Set** button. Gustavo chooses a level, clicks Set, and subsequent server logs stream into the panel. He can rehearse with a test server, started from the root of a built Inspector repository:

```bash
node test-servers/build/server-composable.js --config test-servers/configs/logging-legacy-http.json
```